Capping spend on one of the agents in Anthropic's Claude Ship takes a deliberate step, because that agent carries no spend limit of its own until the organization sets one. Its costs are token-based and come through usage credits. The agent is PR Steward, in public beta as of November 23, 2026, which handles failing checks, merge conflicts and review feedback.